**Q: I've got event dedupe by ID working after reconnects to Claude Managed Agents (beta). Does that tell me which tool calls in the history I still owe an answer?**

Not by itself. Run two checks on each call you find in the session's event history. First, does it already have a result? If so, leave it alone. Second, does your own record show that your client already started it? If so, don't start it again, even though no result has appeared yet. A call that has no result and is absent from your record is one you should start and answer; for a custom tool, the answer is a `user.custom_tool_result` event. This means your client needs its own log of started calls. Async tools have separate reconnection guidance.